**Pasting the server URL doesn't test the listed client**

To check the client secret he entered in the Claude developer portal, Dmitri, who maintains a connector for a surveying company's map archive, pastes his server's URL into Claude by hand. That adds it as a custom connector, which tells him nothing about the secret.

A custom connector that someone adds with a listed server's URL never uses the client secret entered in the portal. Claude uses the portal client for new connections to the published directory listing, with some exceptions.

Enterprise Managed Auth is one of those exceptions. It connects an organization's users without a consent screen, and its sign-ins don't use the OAuth client entered in the developer portal. Registering Claude for those sign-ins has its own prerequisites, which Dmitri handles separately.